Anthropic's 2026 State of AI Agents Report found that a hybrid approach to AI agents was the most common: 47% of organizations both bought off-the-shelf solutions and built internally with APIs or developer toolkits. Another 21% relied on pre-built agents, and 20% built their own using APIs, open-source models or developer toolkits that require coding expertise. Hybrid use rose with company size, from 33% of startups and SMBs to 47% of mid-market companies and 54% of enterprises. Building their own was most common at startups and SMBs (25%, versus 20% and 18%).